**Preparing Windows devices silently so Cowork can run**

To get machines ready for Cowork in Claude Desktop for Windows without an automatic reboot, an administrator turns on the required Windows feature and postpones the restart:

```powershell
Enable-WindowsOptionalFeature -Online -FeatureName VirtualMachinePlatform -All -NoRestart
```

The change isn't active until the device has restarted, and `-NoRestart` holds that step back, so a restart has to be scheduled in the management tool. The feature being enabled is Virtual Machine Platform, which most endpoint management solutions can also install automatically.